**Q: My understanding is that root-cause-capa won't hand me one definitive root cause, only a ranked list. Is that right?**

Yes. The second governing rule of the root-cause-capa skill in Claude for Manufacturing is "Rank, do not conclude." Its output is a set of candidate causal chains, meaning proposed sequences of causes leading to the defect, each with supporting and contradicting evidence. The skill's compatibility notes state that it never produces a single unqualified verdict. The reasoning, in the skill's own words, is that "a confident wrong root cause is worse than a ranked list, because it closes the investigation and the fix fails." Each candidate also names the test that would confirm it or kill it.